Several settings need the user's confirmation before a model and parameter sweep starts: model access, the number of examples in each grid cell, the number of trials to average, and, for a user concerned about rate limits, a cap on concurrency. Anthropic's eval-audit-and-sweep skill has Claude gather these answers in a single pass through `AskUserQuestion`, in the step it titles "Check in before launching."